Samir runs a migration alone and has meetings all afternoon. His fear is returning to find that one agent froze hours earlier while everything appeared to be running.

The Claude Code Migration Kit addresses this with a progress invariant in `prompts/04-translation-kickoff.md`: the count of translated files on disk must grow between polls. The prompt gives Claude, as orchestrator of the worker agents, a specific threshold. A worker that shows no growth for three minutes is to be treated as failed. Claude is then to recover that worker's output from the journal or from disk, and to report the stall.

The prompt is direct about whose responsibility this is. Speaking in the human's voice, it says: "Stalls are yours to heal, not mine to notice." Under these instructions, detecting and recovering from a stuck worker falls to Claude, and Samir learns of it through the report.